Priya builds shipment-tracking software, and she wants to describe the exact JSON structure her code expects from a response instead of explaining it in loose prose. She needs to know how that description is written for the Claude Platform.

The beta Messages API defines an object for this called `BetaJSONOutputFormat`. It has two fields:

```
BetaJSONOutputFormat object
  type: "json_schema"
  schema: map[unknown]
```

The `type` field is always the literal string `"json_schema"`, which identifies the kind of format. The `schema` field holds the JSON schema of the format. Its type, `map[unknown]`, means a map of keys whose values are not restricted to one type. Priya therefore sets `type` to `"json_schema"` and places her shipment schema inside `schema`.